**A `prompt.submit` hook that adds the branch name**

This JavaScript `prompt.submit` hook in a Claude Code mod tells Claude the current branch when a prompt mentions a pull request. Outside a git repository the command fails, so the `exitCode` check sends the prompt on unchanged. The branch goes into `context`, which only Claude reads.

```javascript
on('prompt.submit', async ($, e, next) => {
  if (!/\bPR\b|pull request/i.test(e.text)) return next(e)
  const git = await $.process.run(['git', 'branch', '--show-current'])
  if (git.exitCode !== 0) return next(e)
  return next({ ...e, context: [...(e.context ?? []), 'Current branch: ' + git.stdout.trim()] })
})
```